**Briefing: what the law-student cold-start interview declines to ask, and what it values**

**Subject.** `/law-student:cold-start-interview` is the setup skill for the law-student plugin in Anthropic's claude-for-legal repository. It writes a practice profile that tunes the plugin's study skills to one person.

**No school name.** The interview asks only for school type, T1 through T4. That is the input used to calibrate difficulty in the downstream drill and exam-forecast skills.

**No professor name.** The skill tells Claude not to request it, reasoning that typing it at setup adds friction and no calibration signal. If the name shows up on a past exam or syllabus the student uploads, the plugin uses it for pattern matching.

**No forced categories.** Some users fall outside the standard options. The skill's examples include a non-US law school, a JD/LLM hybrid, a dual degree, a part-time evening program, self-study for a non-UBE state, a foreign-trained attorney preparing for a US bar, a visiting scholar and a PhD candidate auditing courses. For these users Claude is instructed to take a free-form description of the program, build the profile from it and mark each template field as filled, adapted or left empty. The skill holds that a sparse but true profile is better than one made by forcing a fit.

**Documents it prizes.** The skill rates same-professor old exams as the highest-signal exam prep material. Graded essays carrying professor feedback are "gold," in its word, for the writing and IRAC-practice skills. Past outlines help whatever their subject, since the format carries over.